Picture an engineer who uses the Rate Limits API to set a Claude Platform workspace's rate limit above the organization's. The value is stored, yet the workspace gains nothing beyond the organization's figure, because the lower of the two limits is the one enforced. Giving several workspaces limits whose sum exceeds the organization's does not add capacity either. Both cases come back to organization-wide limits, which are always applied.